Whenever the code that builds `tools`, `system` or `messages` for a Claude API request is edited, prompt caching needs to be verified again. A pass at setup says nothing about later edits, and a broken cache raises no error. The place to look is the response's `usage` fields. Better than checking by hand once is something permanent: monitoring on those fields, or an integration test requiring that a repeated identical request report `cache_read_input_tokens > 0`, meaning some tokens were served from cache.